**Q: I made a mistake in an organization invite. I assumed `invites().update(...)` would fix it, like `update` on users, but I can't get it to work in the Anthropic Rust SDK. What am I missing?**

That method doesn't exist. The beta resource `client.beta().organization().invites()` has exactly four methods: `create`, `retrieve`, `list` and `delete`. An existing invite therefore can't be edited through this resource.

You can delete the invite instead. `delete(InviteDeleteParams)` sends `DELETE /v1/organizations/invites/{invite_id}` and returns `InviteDeleteResponse`, a different type from the `BetaOrganizationInvite` that `create` and `retrieve` return. A new invite is then made with `create(InviteCreateParams)`.

```rust
// params: InviteDeleteParams -> InviteDeleteResponse
client.beta().organization().invites().delete(params).await
```